Growing revenue at a private equity portfolio company can come from five directions: bolt-on acquisitions that bring revenue and capabilities; a more effective sales force, through hiring reps, better conversion and a shorter cycle; entry into new geographies, verticals or channels; cross-selling or upselling new products to current customers; and organic growth from higher prices, more volume and market expansion. These five are the revenue growth levers set out in value-creation-plan, a Claude skill in Anthropic's GitHub repository anthropics/financial-services.